**Q: I set my Claude Managed Agents environment to self-hosted, but what actually picks up the tool work on my side? Do I have to write that process myself?**

A worker does it, and Claude Managed Agents (beta) gives you two ways to run one. A self-hosted sandbox moves tool execution into your own infrastructure or VPC, and it is declared like this:

```
config: {type: "self_hosted"}
```

The setup uses `ANTHROPIC_ENVIRONMENT_KEY`. From the SDK, you start the worker with `EnvironmentWorker.run()`. From a shell, the `ant` CLI does the job:

```
ant beta:worker poll
```

Either option works, so choose the one that matches how you run services. What moves to your machines is tool execution, such as bash commands and file operations. The agent loop itself runs on Anthropic's orchestration layer.